**`client.beta.messages.create` with a `fallbacks` list (Python)**

`client.beta.messages.create` accepts a `fallbacks` list for server-side fallback, the beta Claude Messages API feature that reruns a refused request on another model.

```python
client = anthropic.Anthropic()

response = client.beta.messages.create(
    model="claude-opus-5-5",
    max_tokens=1024,
    fallbacks=[
        {"model": "claude-opus-5"},
        {"model": "claude-opus-4-8"},
    ],
    messages=[{"role": "user", "content": "How do I prevent buffer overflows in C?"}],
    betas=["server-side-fallback-2026-07-01"],
)
print(response.model)
```

Every entry has to name a permitted fallback model of the requested model, here `claude-opus-5-5`. An entry may also change settings for its own attempt, `max_tokens` being one. The list holds at most three models.